**Q: We run on Claude Platform on AWS, and a sister team uses the Anthropic-managed Google Cloud offering. Do we both get domain filtering for web tools, and is it tied to particular models?**

Both teams get it, with the same support as the Claude API. Web domain restrictions are the `allowed_domains` and `blocked_domains` lists on the `web_search` and `web_fetch` tools. On the Claude API, Claude Platform on AWS, and Claude Models on Google Cloud (Anthropic managed), support looks like this:

| API | Status | Models |
| --- | --- | --- |
| Messages API | Available | All models |
| Managed Agents | Beta | All models |

Model choice therefore isn't the deciding factor on these three platforms. The API is: restrictions are Available through the Messages API and in Beta through Managed Agents.